**I've got strong opinions about what a review should check, and I'd love to build my own reviewer inside Claude Code. Is that possible, and who's allowed to?**

It is possible, and anyone who writes one can use it. You define the reviewer as either a Claude Code subagent or a skill. During a session, you can invoke it yourself, or Claude can invoke it. It runs in whatever place you run Claude Code. The trigger is the main difference from Code Review, the Team and Enterprise feature for GitHub: that feature responds to pull request activity or an `@claude review` comment on Anthropic infrastructure, while your custom reviewer is invoked during a session.